Why did a prototype's notes from July 2024 rule out calling Claude from the web page, when a teammate's version from that autumn did exactly that? A developer inheriting an in-browser knitting-pattern explainer found both and wanted to know what had changed between them.

The change was in the Claude API's responses. On August 22, 2024, Anthropic added support for using the SDK in browsers by returning CORS headers in the API responses. CORS headers are the response headers that a browser checks before letting a page read a reply from another origin. The July notes predated that release, and the autumn version came after it.

The headers were the API's half of the arrangement. The developer's half was to set `dangerouslyAllowBrowser: true` in the SDK instantiation, which enabled the feature.